**Q: Authentication returned 10. I take it my Zoom Meeting SDK for Windows needs updating?**

Correct. Code 10 is `AUTHRET_CLIENT_INCOMPATIBLE`, which means that the account does not support this SDK version, and the solution is to update the SDK. That reading comes from the authentication table in the partner-built Zoom plugin for Claude, whose Windows guide targets SDK v6.7.2.26830.

Several nearby codes call for other responses. `AUTHRET_UNKNOWN` (5) is an unknown error, so check the logs. With `AUTHRET_SERVICE_BUSY` (6) the service is busy and you should retry later. `AUTHRET_NONE` (7) is the initial status and has no solution listed. `AUTHRET_NETWORKISSUE` (9) signals network issues, and the table says to check the firewall or proxy.